An eval calls a Claude application many times over, so the invocation must be safe to repeat while staying as near to production as possible. The claude-api skill applies that test to three options. Where repetition does no harm, the real entry point can be called as is. Test or mock user IDs against the real prod API or endpoint keep activity isolated and simple to remove. For an app that writes to a database, sends email or causes other external side effects, the stubbing fallback mocks just those dependencies; it is called a thin test-mode wrapper.